Telling a typed-in number from a calculated one in a financial model can be done by font color. Under one such convention, blue means a hard-coded input, black means a formula, and green means a link to another sheet, while a check cell turns red on an error and green when it balances. That convention is the color code laid down in `references/formatting.md` of the 3-statement-model skill, which ships in the model-builder agent plugin of Anthropic's anthropics/financial-services repository on GitHub.